**CircleCI connector: tool count**

The CircleCI connector on the Claude marketplace, which links Claude to a user's CI/CD pipelines, lists 24 tools. Seven cover runs and workflows, five cover jobs, and seven cover deployments. The five that fall outside those groups are:

```
download_usage_data
get_me
get_orb
get_orb_source
validate_config
```

Together the four groups account for every tool on the connector's list.